**No warning on screen is not proof**

Ibrahim staffs an internal help desk. A developer insists that her plugin's automatic checks must be active on the remote server because the app showed no warning today.

When a plugin runs on the host without its hooks in a Claude Desktop SSH remote session, the session shows a message such as one of these:

- `A plugin from your organization runs without its hooks on <host>`, followed by the reason
- `A plugin from your organization has hooks that can’t be sent over SSH, so it runs without them on <host>.`

In some cases the message appears only the first time on a host, so she may have seen it earlier. A missing message doesn't mean that the hooks run. For example, none appears where `allowManagedHooksOnly` or `disableAllHooks` in the device's Claude Code managed settings stops plugin hooks in local sessions too.